**Comparison: three kinds of output from Goodnotes in the Claude marketplace**

The Goodnotes listing in the Claude marketplace describes three ways of producing content, each starting from a different input format. It also provides three tools, and each tool's name contains one of those formats.

| Input | What the listing says Goodnotes produces | Tool whose name matches |
|---|---|---|
| SVG code | Custom vector graphics and illustrations | `draw_svg_image` |
| Mermaid syntax | Structured diagrams | `generate_mermaid_diagram` |
| Markdown content | Formatted rich text documents | `create_markdown_text_document` |

SVG is code that describes vector images. The listing ties it to open-ended visual work and gives four uses: freeform drawings, icons, logos and artistic designs.

Mermaid is a text syntax for describing diagrams. Here the listing's word is "structured", and the diagram types it mentions are flowcharts, mindmaps and timelines. It introduces them with "including", so these three are offered as examples.

Markdown is a plain-text notation for formatting. According to the listing, Goodnotes renders such content as rich text documents, which makes it the one format of the three whose result is a text document.

The closest pair is SVG and Mermaid, since both lead to something visual. In the listing's description they differ in kind: a logo or an icon falls under SVG code, while a mindmap or a timeline falls under Mermaid syntax.